The end of Claude Code's built-in safety check, on February 16, 2027, affects Auto mode sessions in Claude Desktop on 3P differently depending on the model provider. That check reviews actions when the provider doesn't. Once it is gone, sessions that get the provider's review work as before. An action that needs a review and doesn't get one waits for a user's approval or doesn't run.